**How to Approach Working With Anthropic as a Founder**

These steps draw on Anthropic's Problem Solvers page and on what two of the chief executives featured there said about the company.

1. **Watch how other founders work with Anthropic.** The page at claude.com/problem-solvers offers unscripted conversations between founders building on Claude and the Anthropic engineers embedded in their work. The companies represented are Cursor, Legora, Lovable, Replit, Cognition and Genspark.

2. **Look at the Claude Startups Program.** The program gives founders credits to build on Claude models. It also provides community and resources to support growth.

3. **Ask for help and spend time with the team.** This step comes from Anton Osika, co-founder and CEO of Lovable: "My advice to founders working with Anthropic would be to dig into a partnership, ask for help, and spend time with the team. These are humans who really care."

4. **Consider the role of trust in your own product.** Osika's working thesis is that trust is the most underrated advantage in AI, and that gaining it requires craft, care and obsession. Anthropic says that partnering with it has been central to that bet, with dedicated people embedded in Lovable's work.

5. **Weigh what existing customers say about the company.** Michael Truell, co-founder and CEO of Cursor, said that one of the things Cursor really appreciated about Anthropic is "how committed the company is to principles." He added that this "extends to how you serve customers."

The advice and judgments in steps 3 to 5 are the personal views of Osika and Truell.